**The `/v1/user_profiles/{user_profile_id}` path (Claude API beta)**

Get User Profile, Update User Profile and Delete User Profile all share one Claude API beta path. A user profile is the record of a registered end customer. GET returns the profile so that its stored details can be checked. POST changes those details, and any field left out of the request keeps its current value. DELETE removes the profile, for example when the end customer closes their account.

```
GET    /v1/user_profiles/{user_profile_id}
POST   /v1/user_profiles/{user_profile_id}
DELETE /v1/user_profiles/{user_profile_id}
```